Halfway through a first install of self-hosted Claude Managed Agents, a developer building a translation workflow tool remembers that the cluster's nodes support neither gVisor nor Kata, the recommended sandboxed runtimes. She wonders how far to go before switching to `runc`, the standard container runtime.

The stopping point is precise. She follows the stack install up to the moment she saves `cma-values.yaml`, the sandbox values file, and she doesn't run the last `helm install` yet. The `runc` setup comes in between: reserving nodes, creating the RuntimeClass and naming it in that file. She also checks the file's `platform` setting, which must be `eks`, `aks`, or `generic` for `runc`, on a cluster outside Google Kubernetes Engine (GKE). One warning applies throughout: `runc` lets agents' commands share the node's kernel, so a kernel flaw can hand an agent the node and its pods.